Late one evening, a backend engineer notices that her Linux meeting bot logs `[CMD] Send failed: 2` every time a worker thread tries to message participants. The same call succeeds elsewhere in the program.

The thread is the cause. The Zoom plugin's Linux guide, in Anthropic's knowledge-work-plugins repository, states that all Zoom Video SDK calls, including `getCmdChannel()` and `sendCommand()`, must be made from the GLib main thread, the thread that runs the GLib main loop. Calling SDK methods from a `std::thread` or any other background thread returns `ZoomVideoSDKErrors_Internal_Error`, which is error code 2. The rule covers every SDK method, not only the command channel used for custom messages between participants. To fix it, she schedules the SDK call onto the main thread with `g_idle_add()` instead of calling it from the worker.